**Description ambiguity versus name collision in Claude tool use**

Description ambiguity and tool name collision are likely causes of two separate Claude API problems. Ambiguity shows up as Claude calling tool A when tool B was wanted; sharper descriptions fix it, distinguishing tools by when to use them and not only by what they do. A name collision, or an overly generic schema, shows up as a tool that never gets called. For that one, look for duplicate names across the tool list and add `input_examples` so the intended use is concrete.